**I've never written a RuntimeClass. Could someone paste the whole file that self-hosted Claude Managed Agents needs for `runc`, so I don't have to guess at fields?**

Here is the full definition. A RuntimeClass is the Kubernetes object that decides which runtime sandbox pods use and which nodes they run on.

```yaml
apiVersion: node.k8s.io/v1
kind: RuntimeClass
metadata:
  name: runc
handler: runc
scheduling:
  nodeSelector:
    cma.anthropic.com/sandbox-node: "true"
  tolerations:
    - key: cma.anthropic.com/sandbox-node
      operator: Equal
      value: "true"
      effect: NoSchedule
```

Store it as `runc.yaml`, then create the class:

```bash
kubectl apply -f runc.yaml
```

Leave the `scheduling` block in place. If it is removed, sandboxes can end up next to your other workloads. The block expects sandbox nodes that already carry the matching label and taint.